A recipe-planning assistant used to rewrite its opening instructions whenever a user picked a diet. The developer switched to adding the instruction later in the chat, expecting cache savings, but nothing is being read from cache.

The switch was to mid-conversation system messages on the Claude Messages API: `role: "system"` entries appended to `messages`, supported on models such as `claude-opus-5-6`. They leave the earlier prompt unchanged so an existing cached prefix keeps matching. They don't create a cache entry themselves.

Prompt caching happens only when the request includes `cache_control`, and this app never sent it, so there were no savings to preserve. Enable it in one of two ways: set the top-level automatic caching field, or put an explicit breakpoint such as `"cache_control": { "type": "ephemeral" }` on a content block. The diet instruction is then appended after the cached portion.